**Should the first step of my agent's instructions be "set up your toolchain"? That's what I do on a blank VM.**

If your Claude Managed Agents (beta) agent runs in a `cloud` environment, that step is unnecessary for the pre-installed software. The sandbox there is an isolated Linux container on Anthropic-managed infrastructure, and it arrives with programming languages, databases and utilities already in place. The agent can use them immediately, with no installation steps.

The answer changes for self-hosted sandboxes. Those run on your own infrastructure and contain whatever your worker provides, so the pre-installed set does not come with them. Instructions that assume a tool exists because a `cloud` sandbox had it will only hold in a self-hosted sandbox if your worker supplies that tool.